**Reference: the 20 tools of the PDF.net plugin for Claude**

The Claude marketplace lists PDF.net as a plugin that links pdf.net with Claude for editing, generating and organizing PDFs in a chat. Its listing names 20 tools in alphabetical order. The grouping below sorts them by what their names indicate.

*Creating or transforming PDFs (six tools)*

- `generate_pdf_document`
- `merge_pdf_documents`
- `split_pdf_document`
- `compress_pdf_document`
- `convert_pdf_document`
- `copy_pdf_document`

*Working with the editor (four tools)*

- `open_pdf_document_editor`
- `describe_editor_pages`
- `apply_editor_command`
- `open_in_web_editor`

*Library, files and profile (ten tools)*

- `list_document_tree`
- `find_in_documents`
- `create_folder`
- `move_resource`
- `rename_resource`
- `delete_resource`
- `import_file_from_url`
- `download_pdf_document`
- `open_pdf_document_manager`
- `get_profile`

A few naming patterns make the set easier to remember. Five of the six tools in the first group end in the singular `_pdf_document`, while the merge tool ends in the plural `_pdf_documents`. All four tools in the second group have the word `editor` in their names. In the third group, three tools share the suffix `_resource`: the ones for moving, renaming and deleting. Three names across the whole set begin with `open_`, and they refer to the document editor, the web editor and the document manager. The library group is the largest, holding half of the plugin's tools.